A developer asks the Plugins API for 20 items per page and sees the Python loop print far more than 20 plugins from a Claude Enterprise organization. That is expected, because the SDK keeps fetching pages as the loop advances and the number passed is a page size, never a cap on the total.

```python
client = anthropic.Anthropic()

plugins = client.organization.plugins.list(owner_type="organization", limit=20)

for plugin in plugins:
    print(f"{plugin.id}: {plugin.name}")
```

The output covers plugins in the organization's own marketplaces, most recent first. The method doing the work is `client.organization.plugins.list`, and the page-size argument is `limit`.